The disclaimer of the SIL Open Font License 1.1 says the Font Software, meaning the licensed font files, is provided "as is", without warranty of any kind, express or implied. The excluded warranties include merchantability, fitness for a particular purpose and noninfringement of copyright, patent, trademark or other right. It adds that the Copyright Holder is not liable for any claim, damages or other liability arising from use of, inability to use, or other dealings in the Font Software. Anthropic reproduces it in THIRD_PARTY_NOTICES.md of anthropics/skills.